**Workflow improvement is all about hours saved, right? That's all I listed for Claude.**

Speed is only one part. When you describe a workflow to Claude in Claude.ai for improvement, also note four other kinds of trouble:

- **Quality suffers:** "errors creep in during manual data entry."
- **Knowledge is trapped:** "only Sarah knows how to do this."
- **Scaling fails:** "works for 50 clients but breaks at 100."
- **Stress peaks:** "always a rush right before board meetings."

Add these observations to your workflow improvement planning template next to the time estimates. They lead to better solutions than time savings alone.